**Q: Zoom Meeting SDK for Web, Component View. How do I know when someone joins or leaves?**

Subscribe with `client.on(eventName, (payload) => {...})` on the client you got from `ZoomMtgEmbedded.createClient()`. Component View is the SDK's set of embeddable UI components, as opposed to the full-page Client View. The Zoom plugin's web reference, in Anthropic's knowledge-work-plugins repository, shows three events: `user-added` when a user joins, `user-removed` when a user leaves, and `connection-change`, which carries the connection state in `payload.state`.

```javascript
const client = ZoomMtgEmbedded.createClient();

client.on('connection-change', (payload) => {
  console.log('Connection state:', payload.state);
});

client.on('user-added', (payload) => {
  console.log('User joined:', payload);
});

client.on('user-removed', (payload) => {
  console.log('User left:', payload);
});
```